A city clerk has about forty amendments to apply to a council policy in Word, each of which must appear as a reviewable change. She worries that some will be missed, or that one error will be hard to find among so many.

The redlining workflow of the docx skill in Anthropic's claude-agent-sdk-demos repository addresses this. Redlining means recording edits as tracked changes. Claude plans the full set of tracked changes in markdown before implementing them in OOXML, the XML inside the Word file. The skill flags as critical that all changes must be implemented systematically. Related changes are grouped into batches of 3-10, a size the skill says keeps debugging manageable while maintaining efficiency, and each batch is tested before Claude moves to the next. The clerk's forty amendments would therefore go in as several tested batches.